**Does the environment key log my worker in to my MCP server too?**

*My self-hosted worker already has `ANTHROPIC_ENVIRONMENT_KEY`, and the MCP server I'm wrapping as custom tools requires auth.*

The environment key authorizes the worker to post custom tool results in Claude Managed Agents (beta). Credentials for your own MCP server go on the option you hand to the MCP transport, and its name depends on the language:

- Python: `http_client`
- TypeScript: `requestInit`
- Go: `HTTPClient`
- C#: `AdditionalHeaders`
- Java: `.customizeRequest()`
- PHP and Ruby: `headers`
- Rust: `.custom_headers()`

A plain Python call such as `streamable_http_client(MCP_SERVER_URL)` connects without authentication, so configure `http_client` when the server expects credentials.